**Reply to an Internal Help Request: Switching Models in a Foundry App That Uses Agent Skills**

Hi Tomás,

You asked whether moving your slide-deck generator from `claude-opus-5` to `claude-haiku-4-5-20251001` on Microsoft Foundry puts its Agent Skills at risk. (For others reading the thread, a Skill is a package of instructions and optional scripts that Claude picks up when it fits the request.)

The model is not the obstacle. Agent Skills are available on every Claude model, and Foundry's availability for the Messages API covers all models as well.

Here is what I would verify instead.

First, the deployment type. Skills on Foundry are limited to Hosted on Anthropic deployments, so confirm that the deployment you create for the new model is of that kind.

Second, the request body. When you rebuild it, keep the code execution tool. Listing `type` and `skill_id` in `container.skills` says which Skills to use, but they run in the code execution tool's container, and the request needs both parts.

Third, any helper script that downloads Skill versions. Foundry does not support this call:

```
GET /v1/skills/{skill_id}/versions/{version}/content
```

You also asked what to put in the data handling row of your project page. Agent Skills are not eligible for zero data retention (ZDR) and not eligible for HIPAA. That status applies to `/v1/skills` and to `/v1/messages` requests that use `skills`. Skill definitions and execution data are kept under Anthropic's standard data retention policy.

Ines